**Nightly job finishes, and I need every output of the Claude Managed Agents session copied onto the server. What does that loop look like in TypeScript?**

List the session's files, skip those that aren't downloadable, fetch the bytes of the rest and write them under their IDs:

```typescript
import fs from "fs";

const outDir = `session_files/${session.id}`;
fs.mkdirSync(outDir, { recursive: true });

const files = await client.beta.files.list({
  scope_id: session.id,
  betas: ["managed-agents-2026-04-01"],
});
for (const f of files.data) {
  if (!f.downloadable) continue;
  const resp = await client.beta.files.download(f.id);
  const buffer = Buffer.from(await resp.arrayBuffer());
  fs.writeFileSync(`${outDir}/${f.id}`, buffer);
}
```

The skip is needed because mounted input files appear in the list too. The path uses `f.id` since `f.filename` is untrusted and must not serve as a path.